# How to start a submission to Anthropic's directory

Anthropic's directory (claude.ai/directory) lists plugins and connectors for Claude. Submissions come from a claude.ai account, and three checks come before the first click.

## Check your account

1. **Confirm the plan.** Pro, Max, Ultra, Team, and Enterprise accounts can submit. A Free account cannot.
2. **Confirm the role.** On Pro, Max, and Ultra, you submit from your own account and no role applies. On Team and Enterprise, an Owner can submit. Enterprise adds one more route: an Owner can give other members the **Directory** permission through a custom role under **Organization settings > Roles**. If you hold neither role, ask an Owner.
3. **Confirm the organization.** The listing belongs to whichever organization you submit from, so pick the one that should own it long term. This matters especially for a plugin bundle, which is a plugin folder submitted from a GitHub repository. The first organization to submit a given repository folder holds that listing, and the portal refuses the same folder from a second organization.

## Open the submission

1. Go to the developer portal at claude.ai/directory/manage. You use the same portal later to maintain the listing.
2. Select **Submit new**.
3. Under **What would you like to submit?**, choose **Plugin bundle** or **MCP connector**. An MCP connector is one remote MCP server.
4. Work through the pre-submission checklist for the kind you chose, then its submit page. A bundle uses the plugin checklist, and a connector uses the connector checklist.